**`CLAUDE_CODE_OPUS_4_6_FAST_MODE_OVERRIDE` in Claude Code**

`CLAUDE_CODE_OPUS_4_6_FAST_MODE_OVERRIDE` is an environment variable that Claude Code removed in version 2.1.160, released on June 2, 2026. From that version on it is a no-op, which means that Claude Code behaves the same whether the variable is set or not.